**Raw counts and cell type labels: what a deconvolution reference must hold**

Raw counts and cell type annotations both have to be present in a single-cell dataset before it can serve as a deconvolution reference in Anthropic's bio-research plugin. In the example code, the labels sit in the `cell_type` column of `obs`, and `X` is copied to a layer named `counts` after `sc.read_h5ad` loads the data. This is step 2 of the DestVI workflow in the plugin's scvi-tools skill.

```python
adata_sc = sc.read_h5ad("reference_scrna.h5ad")
print(adata_sc.obs['cell_type'].value_counts())
adata_sc.layers["counts"] = adata_sc.X.copy()
```